Cookie import lets users bring cookies and site data from another browser on their computer into Claude's built-in browser, so that sites open already signed in. The built-in browser is the one in the side panel of the Claude desktop app. Cookie import is on by default on Team and Enterprise plans. In organizations that have enabled HIPAA, it stays off until an owner turns it on.